Logic synthesis in a chip-design assistant takes several minutes, and the engineer sits in front of a silent chat until the custom `run_synthesis` tool returns. The developer wants Claude to keep talking and calling other tools in the meantime.

Async tools on the Messages API handle this, on Claude Opus 4.8 and newer models, with no beta header of their own. The application answers the call at once with a `tool_result` block that has `status: "running"`, which means that the call is unfinished and accepts more results. The status has to be on the call's first result, because a first result with no `status` is final, whatever its `content` says.

Keep that `content` short: say that synthesis is still going and give the job ID. The output follows later in another `tool_result` block for the same call. The request also needs the wait tool, `wait_20261101`, in `tools`.